An advisor reading a document made with Anthropic's Claude for Financial Advisors plugin may want to see the actual page behind a statement cited to the CAIS provider. A normal CAIS read does not show that page: it passes along the citations and the link to the CAISey session, and both end up in the document. Displaying the page is a separate request with its own rules, which the plugin keeps in the file `providers/cais/cited-pages.md` under the heading "Showing a page CAISey cited".